A long description squeezed onto one YAML line annoys the developer of a genealogy-research tool. He would like to write it as an ordinary paragraph and asks where that text would end up.

`ant apply` (`ant` CLI 1.30.0 or later) accepts YAML, JSON, or Markdown for every Claude API resource it manages except a skill. In Markdown, the frontmatter is the request body, and the prose fills the text field of that kind:

- For an agent, it fills `system`.
- For an environment or memory store, it fills `description`.
- For a deployment, it becomes the first message.

His memory store can therefore be `memory_stores/family-notes.md`:

```markdown
---
name: Family notes
---

Spelling variants and open questions recorded between runs.
```

Vaults are the exception to watch. A vault has no text field, so `ant apply` refuses a vault Markdown file that has prose.